**Where the toml port had to carry a TODO(port) marker**

A confirmed audit row can still contain a faulty supporting statement. The toml 0.10.2 run preserved in Anthropic's anthropics/code-migration-kit-with-claude-code repository shows this. That run moved the Python library toml 0.10.2 to TypeScript, and skeptic round 1 of its inventory audit confirmed 20/20 rows with none refuted. The corrections it applied went to the quality of the evidence rather than to the types. Two of the findings, both in encoder.py, required a `TODO(port)` marker, a flag placed in the translated code.

The first concerned the row for encoder.py:197. That row had asserted that the code "misbehaves identically" in both languages, and the audit marked the assertion false. Python raises a `TypeError` at line 188, whereas the JavaScript `for...in` loop silently no-ops, meaning that it does nothing and reports nothing. Because the two behaviors differ, the audit concluded that the divergence must carry `TODO(port)` in the translation.

The second concerned encoder.py:203, where `dump_sections` calls itself recursively. The audit found that this call passes raw list elements. Its prescription for that site had two parts, a cast and a `TODO(port)` marker.

The causes of the two markers were therefore different. At the encoder.py:197 row the marker records a behavioral divergence between Python and JavaScript, while at encoder.py:203 it accompanies a cast on a recursive call. Both findings appear in examples/run1-toml/audit-notes.md.